**Does the Qodo plugin for Claude Code need credentials? If so, where do they go?**

A Qodo API key is required. You can get one at app.qodo.ai, and the key has to be configured in this file:

```
~/.qodo/config.json
```

The plugin connects to Qodo's AI-powered code quality platform and offers two skills. Running `/qodo-get-rules` loads relevant coding standards before a coding task, and running `/qodo-pr-resolver` pulls in Qodo's review comments on the current branch's pull request so that they can be fixed one by one or all at once.